Anjali leads a design team and learns best from finished work. She wants to see complete, working Claude skills, ideally ones that produce slide decks or relate to products like Figma, and adapt them instead of starting from a blank file.

Anthropic's Complete Guide to Building Skills for Claude points to three collections of full, production-ready skills. Document Skills cover PDF, DOCX, PPTX and XLSX creation. Example Skills show various workflow patterns. The Partner Skills Directory presents skills from partners such as Asana, Atlassian, Canva, Figma, Sentry, Zapier and more.

The guide says that these repositories stay up to date and include examples beyond the ones it covers itself. Its advice is to clone them, modify them for the use case at hand, and use them as templates. Anjali starts with the PPTX skill for decks and browses the Partner Skills Directory for Figma's skills.